A web application on Domino that has proxy or routing problems can be checked for misconfigurations in `vite.config.js`, `package.json`, and `app.sh`. The Domino Data Lab plugin, listed in the Claude marketplace for data science teams, provides a command that analyzes those three files in order to debug such issues. Its name is:

```
/domino-debug-proxy
```